**Blocking every plugin marketplace in Claude Code**

To shut out all marketplace sources, even the official marketplace, an administrator gives the managed allowlist the value `[]`. That list only grants permission. Naming a marketplace on it doesn't register that marketplace, the plugins inside a permitted marketplace aren't filtered, and `--plugin-dir` keeps working. The key is `strictKnownMarketplaces`. Clients on v2.1.232 or later also accept `allowedMarketplaces`, and older clients ignore that spelling.